**My older Python Agent SDK code sets `max_thinking_tokens` and `debug_stderr` on the options object. Are those still the right fields?**

Both are still present on `ClaudeAgentOptions` in the Python Claude Agent SDK, but both are deprecated. For thinking, use the `thinking` field, typed `ThinkingConfig | None`, in place of `max_thinking_tokens`.

`debug_stderr`, which defaults to `sys.stderr`, is deprecated too. There is a separate field named `stderr` that accepts a callback of type `Callable[[str], None]`, meaning a function that takes one string and returns nothing. Its default is `None`.

```python
from claude_agent_sdk import ClaudeAgentOptions


def log_stderr(text: str) -> None:
    print(text)


options = ClaudeAgentOptions(stderr=log_stderr)
```